Consider a reviewer who finds that a tunnel proxy permits a CIDR range far larger than the handful of MCP servers it fronts. The fix is to shrink the ranges until they cover those servers and as little else as possible. This matters because the list is the proxy's main protection against server-side request forgery (SSRF). For MCP tunnels on Claude Platform, currently a research preview, the setting to tighten is `upstream.allowed_ips`.